More than 500 files in a codebase is one of three signals that automated code quality checks would be worthwhile; frequent code changes and a team's wish for consistent review are the other two. To meet that need, Anthropic's claude-code-setup plugin suggests a subagent, a separate specialized Claude instance, that performs the review in parallel so the developer can keep working. It is given Read, Grep, Glob and Bash and runs on sonnet for a balance of quality and speed. The plugin's claude-automation-recommender skill calls this template code-reviewer.